**Claude Code v2.1.348 and custom model names**

Claude Code v2.1.348 or later keeps auto mode's server-side checks working when a model name on an LLM gateway or on Microsoft Foundry contains the ID of an older model than the one it serves. With such a name, versions before v2.1.347 can fail the checks in two cases: tool calls that a hook changed, and work that a subagent returns. Skip v2.1.347 itself, because that release can fail behind some gateways.